Rewriting request and response shapes is an extra step in a move to Claude Platform on AWS for code that calls InvokeModel or Converse on Amazon Bedrock `bedrock-runtime`; those shapes must become Messages API format. Bodies already in that format can stay, leaving a new base URL, SigV4 service name, model IDs and the `anthropic-workspace-id` header to handle. That lighter path applies to Claude in Amazon Bedrock, known as `bedrock-mantle`.